Agent memory cleanup is a step to complete before moving to Claude Fable 5.2. Memory files, notes, and instruction files collect cautions over time, and some of them might have been written by the model itself. Two edits are recommended. Delete any caution whose reason has expired, and rewrite each absolute rule so that it states its scope and the reason behind it. Where a system is already stuck, consider a restart with its memory and notes trimmed.